**Do changes to what users see count for reclassification, or only changes to what they type?**

*We show only our own catalog data today, and product wants to display Claude's written text plus a "refine this" prompt.*

Both of those plans require classifying the offering again, before you make either change. Showing Claude's output where you used to show only your own data is one trigger on Claude Platform. Letting people edit or extend a result by prompting is another.

An offering is non-promptable while your product reliably limits the instructions, the output, or both. It's promptable once end customers (your own customers) can instruct Claude in their own words and get back whatever they ask for. If the new design leaves you unsure, contact your Anthropic account team.